**What does Claude Tag actually do for catching up on Slack?**

*I keep hearing Claude can help me catch up on Slack. What kinds of catching up does it cover?*

Claude Tag, which you address as `@Claude` in Slack, summarizes threads and channels on demand. Its catch-up use case covers three needs. First, there are one-off recaps, where you ask once about a thread or a channel and get a single summary back. Second, there is a scheduled morning rollup of open threads, which posts on a schedule you set. Third, you can see what is waiting on you. Choose a one-off recap after time away from a busy conversation, and choose the scheduled rollup when re-reading channels takes up the start of every day.